**Clearing, replacing or leaving a Claude Tag Bundle's Plugin list**

To remove every Plugin from a Claude Tag Bundle through the Claude API's beta Update Bundle Plugins method, a caller sends an empty list or null:

```json
{"plugin_ids": []}
```

```json
{"plugin_ids": null}
```

A non-empty list of strings becomes the Bundle's entire new list, so any entry missing from it is dropped. Omitting the field is different from sending null: the Bundle keeps what it had. All three outcomes depend on one optional body parameter, `plugin_ids`.